`enabled`, `instructions`, `model`, `environment_id`, and `guest_policy` are the Claude Tag settings whose outside edits Terraform reverts. After someone changes one in claude.ai or Slack, the next apply restores it if your configuration declares it and clears it if the configuration omits it. An organization owner can turn on Claude Tag read-only mode to stop most such changes, and that mode doesn't block the Anthropic provider. The Claude Tag API is a beta limited to Claude Enterprise organizations.